**Which Node.js version and SDK background suit interactive MCP development?**

Version 20 is the lowest Node.js release to have installed, and any higher version also qualifies. A machine running something older falls short of the requirement. On the knowledge side, a developer who has already used the MCP TypeScript SDK will follow the server-side patterns more easily. These are the runtime requirement and the helpful SDK background for building an MCP App, an interactive UI application for the Model Context Protocol (MCP).